An organization that works with protected health information (PHI), holds a Business Associate Agreement (BAA) with Anthropic, and is on a Claude Enterprise plan has one organization setting that spans chat, unified Claude, local sessions of Claude Code and Cowork (called local mode), Claude Code cloud sessions, cloud-run scheduled tasks, and Remote Control. Applying it limits some features in those products as well. That setting is called the unified HIPAA configuration.